**Q: Where in gateway.yaml do I paste the AWS access keys so Claude apps gateway can call Bedrock?**

In the AWS example you don't paste any. Give the Amazon Bedrock entry in the `upstreams` block an empty `auth` value:

```yaml
upstreams:
  - provider: bedrock
    region: <your-region>
    auth: {}
```

With `auth: {}`, Claude apps gateway authenticates through the AWS default credential chain. On ECS the credentials come from the task role, and on EKS they come from the IRSA (IAM Roles for Service Accounts) role. Set `region` to the same region your IAM policy's ARNs cover. A Claude Platform on AWS upstream uses a different entry and different credentials from this Bedrock one.